Yusuf, a mobile game developer, copies snippets from his editor into a chat window and pastes the replies back. He has heard that Anthropic offers a coding product and would like a guided introduction, from setting it up to extending it.

The product is Claude Code, and the Claude Academy course "Building with the Claude API" covers it in the section titled "Anthropic apps - Claude Code and computer use". The section has four lessons:

- Anthropic apps
- Claude Code setup
- Claude Code in action
- Enhancements with MCP servers

Yusuf can find the course at academy.claude.com. The second lesson deals with setting up Claude Code and the third shows it in action. The fourth concerns MCP servers, where MCP means Model Context Protocol. That protocol has its own section directly before this one in the course, should he want the background first.